In the secrets store of a knitting-pattern marketplace sit several Claude keys, most of them tied to the "production" workspace. A developer wants to pick one for a small script that prints which networks may reach the company's Claude Console organization.

Reading that list is a job for the IP allowlist Admin API (beta), through `GET /v1/organizations/ip_allowlist`. A personal key or a service account key can make the read, but the choice should meet two conditions: the key isn't scoped to a workspace, and the account linked to it has the admin role. The production workspace keys fail the first condition, so the developer looks for an unscoped key on an admin account. Such a key is for reading; replacing the list takes an access token. Anyone still on an individual Claude Console account has an earlier step, which is to set up an organization before using this API.